**Q: I saw `-d` in a cURL call to the Claude Enterprise usage report and assumed it's a POST with a body. Do I send the start date that way?**

No, `/v1/organizations/analytics/usage_report` is a GET endpoint, and `starting_at` is a query parameter. In cURL, pair `-G` with `-d` to pass it:

```bash
curl -G https://api.anthropic.com/v1/organizations/analytics/usage_report \
    -H 'anthropic-version: 2026-10-21' \
    -H "Authorization: Bearer $ANTHROPIC_API_KEY" \
    -d 'starting_at=2026-09-01T00:00:00Z'
```

Write the value as a timezone-aware RFC 3339 timestamp. It can't be earlier than 2026-01-01T00:00:00Z and, on the first page, must fall on a UTC day no more than 456 days before the current UTC day. This legacy Claude API report requires a Claude Enterprise plan and a `read:analytics` key; new integrations should use `GET /v1/organizations/analytics/usage`.